**What each Admin API workspace endpoint acts on (Claude Platform on AWS)**

Admin API workspace endpoints on Claude Platform on AWS fall into two groups, and neither requires the `anthropic-workspace-id` header.

- Create and list operate on the organization.
- Get, update, and archive operate on one workspace, whose ID comes from the URL path.

For create, the endpoint matters: the new workspace is bound to the AWS region of whichever endpoint received the call.